**Am I right that the Pitch Agent's formatting standards defer to whatever template we're using instead of imposing their own look?**

Yes, they are meant to be adapted to the specific template in use. The formatting standards of the pitch-deck skill in Anthropic's Pitch Agent plugin, in the anthropics/financial-services repository, name four areas of adaptation. For colors, use the template's brand colors; the standards do not prescribe specific ones. For fonts, use the template's font family. For spacing, match the conventions the template already follows. For layout, follow the template's section structure. A small set of principles, such as readable text and real table objects, still holds whatever the template.